# How to build a shared handbook project in Claude

A project in Claude holds files and instructions you reuse, and chats started in it work from them. These steps create one for an employee handbook. The same steps suit onboarding, benefits enrollment, or a review cycle.

1. Open **Projects** and click **New project**.
2. Enter a name, such as "People team handbook".
3. Look for a **Project coordinator** switch. If it appears, leave it off, because the project can be shared with your team only when it is off.
4. Click **Create project**.
5. Add your files, such as the handbook, leave addenda, onboarding template, and hiring manager's notes.
6. Paste in instructions and change the details to match your team.
7. Start new HR chats inside the project from now on.

These instructions are a good starting point:

```text
Answer only from the documents in this project. Quote the section you used, with its heading. Say which employee group and location each answer applies to, and say plainly when the documents don't cover something.

Keep the policy's own wording on entitlements ("may," "up to"). Do not recommend a decision about a person.
```

## Before you share it

Project sharing is available on Team and Enterprise plans. It puts your People partners on the same handbook and the same rules.

Chats and files behave differently once the project is shared. Your chats in the project stay hidden from other members unless you share them. The files are open to members, so keep an individual's pay, health, and performance details out of anything you add.